**Memo to a new teammate: why our two Claude Haiku 4.5 agents have different advisor prompts**

You will notice that our refactoring agent and our help-center lookup agent use different system prompts, even though both run Claude Haiku 4.5 with the advisor tool. The advisor tool is a beta feature (header `advisor-tool-2026-03-01`) that lets a fast executor model consult a stronger advisor model in the middle of a response.

The reason is how Haiku 4.5 treats the default advisor guidance. It applies that guidance conservatively. A low call rate is right for research and lookup, but in coding an early consult is reliably worth its cost, so the restraint gives up quality. Opus executors are different: they typically consult at an appropriate rate without additional prompting.

Anthropic provides an alternative system prompt block for Haiku executors whose work is predominantly coding or write tasks. On an internal coding benchmark, a close variant lifted Haiku pass rates by roughly 7.5 percentage points over the built-in default. The refactoring agent uses this block, and it takes the place of the standard suggested timing and advice blocks. Please don't paste it in beside them. The separate Opus checkpoint block works the other way: it is added to the system prompt when Opus is under-calling.

The lookup agent does not get the Haiku block. On an internal browse-comprehension benchmark (n = 1,266), a close variant scored roughly 4 percentage points of accuracy below the built-in default.

If you build an agent that mixes coding with substantial lookup or retrieval, keep the standard suggested blocks. The alternative is to switch to the Haiku block only when a workload-type signal you already compute says the job is coding.